**Is cost_optimization/assets/policy_manual.md in Anthropic's claude-cookbooks repo a real insurer's internal manual? It says "Internal Use Only."**

No. That file in Anthropic's claude-cookbooks GitHub repository is sample data. It is written as an internal "Auto Claims Adjudication Manual" for Acme Insurance, a made-up insurer, and the internal classification is part of the fiction. Section 6 holds an invented authority and approval matrix for claims roles, running from Adjuster I up to a Large Loss Committee, along with escalation and reserve rules. Section 7 supplies customer letter templates with bracketed placeholders such as [CLAIM #] and [DATE OF LOSS]. Section 8 covers regulatory and timeline requirements. The dollar limits in the matrix describe Acme's fictional roles only.